**Our contracts look nothing like the sample sublease**

*We summarize short vendor agreements with Claude, not 300,000-character subleases. Published estimates don't fit us. How do I build a number finance can use?*

Measure it on your own files. Output length varies by document and between runs, so a small trial is the dependable basis:

1. Summarize a few of your vendor agreements with the model you plan to use.
2. Multiply each response's token counts by that model's rates on Anthropic's Pricing page.
3. Average the costs.
4. Scale the average to your number of documents.

On Claude Opus 5.6, for example, the rates are $4.00 USD per million input tokens and $20.00 USD per million output tokens. On Claude Haiku 5.5, check whether each prompt is over 100,000 tokens, since long-prompt prices apply there.